Listing threads and their events is the first step in finding the calls that still wait on the client after a reconnect to a Claude Managed Agents session with async tools (beta). List the session's threads, and then list the events of each thread from the start. Don't resume from the last event that you read, because an event can become readable later than an event that follows it.